**Decision guide: from symptom to suspect in a Zoom Meeting SDK macOS app**

The preflight runbook in the `meeting-sdk/macos` skill of the Zoom plugin, a partner-built Claude plugin in the anthropics/knowledge-work-plugins repository, offers three quick probes and a fast decision tree. Both are meant for use before deep debugging.

**Run the probes.** Each is a short yes-or-no check.

1. Do SDK initialization and authentication succeed before any attempt to join or start a meeting?
2. Does the join/start flow complete once on the target platform, without stale state?
3. Do the core media controls for audio, video and share respond to the expected events?

**Then match the symptom to a branch of the tree.**

*Is the app getting 401 or signature errors?* The runbook names three suspects: the claims in the signature that the backend generates, time skew (a difference between clocks), and a mismatch in the app credentials.

*Does the UI load while joining fails?* Look for a wrong role, a wrong ZAK or a wrong password field, or for invalid meeting data. The ZAK is the credential that the runbook lists for host start flows when needed.

*Do events behave randomly?* The listeners are the likely place to look. According to the runbook, this pattern points to listeners that were attached multiple times or detached too early.